**`BetaFallbackState` in the Java, PHP, and Ruby Claude SDKs**

`BetaFallbackState` is the state for the client-side refusal fallback middleware, the beta Claude SDK feature that retries requests ending in `stop_reason: "refusal"`.

| SDK | Create | Pass |
| --- | --- | --- |
| Java | `BetaFallbackState.create()` | `RequestOptions.builder().fallbackState(state)` |
| PHP | `new BetaFallbackState()` | The `fallbackState` request option, or the constructor's `state` |
| Ruby | `Anthropic::BetaFallbackState.new` | `request_options: {fallback_state: state}` |

Ruby spells the option in snake case, while Java and PHP use `fallbackState`.